**`query` from the TypeScript Agent SDK on Claude Platform on AWS**

`query`, imported from `@anthropic-ai/claude-agent-sdk`, takes a prompt and yields messages. It targets Claude Platform on AWS, the Anthropic-operated Claude API with AWS authentication, when the right variables are set on `process.env` before the call:

```typescript
import { query } from "@anthropic-ai/claude-agent-sdk";

process.env.CLAUDE_CODE_USE_ANTHROPIC_AWS = "1";
process.env.ANTHROPIC_AWS_WORKSPACE_ID = "wrkspc_01ABCDEFGHIJKLMN";
process.env.AWS_REGION = "us-east-1";

for await (const msg of query({ prompt: "What's in this repo?" })) {
  console.log(msg);
}
```

The workspace ID shown is an example to replace with your own. Requests are signed with SigV4 using the ambient AWS credential chain. For a workspace API key instead, set `ANTHROPIC_AWS_API_KEY` the same way.